**Is federation mandatory for a tunnel?**

No. A team deploying MCP tunnels (research preview on Claude Platform) can run the in-network tunnel stack with no federation setup and still be on a fully supported path, whether it deploys with Helm or with Docker Compose. Each of those deploy guides covers the case under a tab labeled **Without programmatic access**, and the approach is called the manual flow. A team free to choose either way is pointed to the other option, which relies on Workload Identity Federation and goes by the name programmatic access.